A developer browsing Anthropic's k12-teacher-skills repository on GitHub wants to know where the advice on adapting reading and writing lessons is kept. She has found the skill that turns one lesson into below, at and above proficiency-level versions, and she wants to see the guidance for English classes.

That guidance is in `plugin/skills/k12-lesson-differentiation/references/ela.md`, titled "ELA — differentiation pedagogy". ELA stands for English language arts. The `k12-lesson-differentiation` skill loads the file when the subject is **ela**.

The file covers how to identify the teacher's source lesson, how to ground the work in standards, and a set of differentiation rules. Its instruction on those rules leaves no room for choosing among them: "Apply all eight rules to every differentiated lesson." A poetry lesson and an argument-writing lesson each get the full set.